**Tunnel hostname: its parts and who can connect**

"Tunnel hostname" is the Claude Enterprise term for the address that an MCP tunnel route receives. It joins two parts: the route's name and the tunnel domain, which appears on the tunnel's page in claude.ai. For a route named `auth`, the result looks like `https://auth.abc123.tunnel.anthropic.com`. The URL carries no port. Connections to it are accepted only from Claude, so a member's browser cannot load it.